To keep a covered claude.ai upload out of Anthropic's storage and stop that upload from going to Claude, the organization's AI security server answers the file check with `deny`. Letting the file continue normally takes the other verdict, `allow`. These outcomes hold when **Check files** and **Enforce verdicts** are on, shadow mode isn't active, and the upload is within the rollout percentage. File checks are part of Inference hooks, in beta for Claude Enterprise.